**Q: Writing the function that builds the text for `wait` answers. What are the cases, and what goes in the seconds field?**

For async tools on the Claude Messages API, Anthropic recommends wording that tells Claude how the wait ended. The API doesn't check it. Choose the `content` by what the same message holds:

- With a late result, whether running or final: `A result arrived.`
- With no late result and a call still running: `No news. The wait ended after {seconds} seconds.`
- With no late result and no call left running: `No call is running.`

A late result is a further `tool_result` for a call first answered with `status: "running"`. Fill `{seconds}` with the whole seconds that you held the `wait` call, and use `0` if you answered without holding.